**Q: My connector is declared in `.mcp.json`, so the legal-builder-hub interview should give it a ✓, shouldn't it? It showed ⚪ instead.**

A declaration is not enough for a ✓. When probing integrations, the cold-start interview of legal-builder-hub, a plugin in Anthropic's anthropics/claude-for-legal repository, tells Claude to report ✓ only if an MCP tool call actually succeeded. A connector that is configured but untested gets ⚪, together with a one-line how-to for confirming it. The skill says never to report ✓ based on `.mcp.json` declarations alone, and gives its reason: "that misleads users into thinking something is wired up when it isn't." Your ⚪ therefore marks a connector that is configured but not yet confirmed by a successful tool call.